# Handover memo: the desktop assistant

You are taking over a Python service that runs `claude-opus-5-6` on the Claude Messages API with the computer use tool. Three parts of it could look removable, and each has a reason to stay.

**The three-entry `tools` list.** Computer use does not have to be the only tool in a request. We declare the bash and text editor tools in the same array because the model typically uses them alongside desktop actions:

```python
tools = [
    {"type": "bash_20250124", "name": "bash"},
    {"type": "text_editor_20250728", "name": "str_replace_based_edit_tool"},
    {"type": "computer_toolset_20260801"},
]
```

**The confirmation prompt inside the inner loop.** An operator approves consequential actions, such as agreeing to terms of service. The check sits in front of each `tool_use` block. `claude-opus-5-6` can send a batch, which is several actions in one response that we run in order, and a batch can finish a multistep action before the turn ends. A check placed between turns would come too late. The agent loop itself, in which we return results and the model either requests more actions or replies in text, involves no user input, so this check is something we added.

**The detailed failure results.** When an action in a batch fails, we run nothing further, but we answer every block. Finished actions return their usual output, the failed action returns `is_error: true` with an explanation, and the rest return `is_error: true` with `Not executed: an earlier computer action in this turn failed.` `claude-opus-5-6` reads these `tool_result` blocks to learn which actions went through, which one broke and which never ran, and it makes a new plan on its following turn.